**The `webviewId` parameter in Zoom's Layers API docs**

`webviewId` is a parameter that official Zoom guides include in their `drawWebView` and `clearWebView` examples. The partner-built Zoom plugin's Layers API reference, in Anthropic's knowledge-work-plugins repository, flags this as a documentation inconsistency: the TypeDoc type definitions at v0.16.36 do not list it, and they show `clearWebView()` taking no parameters. Since an app has only one webview, the reference says the parameter may be vestigial and recommends leaving it out when in doubt.

```javascript
await zoomSdk.clearWebView();
```